**400 after adding a newer model to `fallbacks`**

*My request worked on a Claude 5.5 model with a schema and a strict server tool. I added a newer model to `fallbacks` under the Claude API's server-side fallback beta, and now it errors. Why?*

The API rejects that combination. It returns a 400 error when all of these hold:

- The request has a schema.
- The requested model is Claude 5.5 or earlier.
- `fallbacks` lists a model later than Claude 5.5.
- The request has a strict server tool other than code execution.

Code execution is the exception, so a strict code execution tool doesn't trigger this error. Check which of your server tools are strict. If you need one that isn't code execution, take the later model out of `fallbacks`.